**How ineligible customers can end up with ZDR by accident**

Zero data retention (ZDR) can reach customers who don't qualify if a company on Claude Platform accepts terms before it is ready. Linked organizations widen the effect, since one acceptance can switch on ZDR in the rest. A company offering ZDR from several organizations therefore finishes separating eligible traffic in every one first. Organizations that aren't linked each need their own acceptance. The terms that call for this ordering are the Platform Zero Data Retention terms.